No edit to an existing Claude Platform workspace changes where its data is stored at rest or where endpoint processing such as code execution occurs. That location is decided while the workspace is being made. From the Claude Console's workspaces list (`platform.claude.com/settings/workspaces`), the **Create workspace** button leads to `platform.claude.com/settings/workspaces/new`. After typing a name, check the geo field, currently limited to `"us"`, and finish with **Create workspace**. The field is labeled **Workspace geo**, and it doesn't appear on Claude Models on Google Cloud (Anthropic managed).